Dele built a support assistant on Claude with Amazon Bedrock, and it needs to look up order status in his company's system. His workaround is to scan replies for phrases like "check the order" and trigger his code by hand-written rules.

The "Tool use" section of the Claude Academy course Claude with Amazon Bedrock covers connecting Claude to functions like his. After Introducing tool use, the lessons go through tool functions, JSON Schema for tools, handling tool use responses, running tool functions and sending tool results. It continues with multi-turn conversations with tools, adding multiple tools and batch tool use, then structured data with tools, flexible tool extraction and the text editor tool. Dele can take the lessons in order and check his understanding with the quiz on tool use.